**Q: If I run `/create-docker-mcp-tunnel`, does Claude handle absolutely everything, or do I still have to click around somewhere?**

You still have a part to play. The `/create-docker-mcp-tunnel` command in the mcp-tunnels plugin, which sets up an Anthropic MCP tunnel to a private MCP server, divides the work in two. Claude runs the local commands, and you perform the Claude Console actions that only you can do: creating the tunnel and uploading the CA (certificate authority) certificate.

The command instructs Claude to be "a careful operator": explain each step briefly, run the commands, check the output, and stop with a clear diagnosis if something fails. Its frontmatter limits the allowed tools to five:

```
allowed-tools: [Bash, Read, Write, Edit, AskUserQuestion]
```